A response with `stop_reason: "refusal"` and no generated output stopped being billable on the Claude API on June 2, 2026. Both parts of the condition matter: the request must end with that stop reason, and Claude must not have generated any output. The change as announced covered only refusals that meet these two conditions.

```
stop_reason: "refusal"
```